**If our Linux SSH host has a 60-minute limit for Claude Desktop remote sessions, does the clock start the second I shut my laptop lid?**

It starts somewhat later. The count toward the unattended time limit begins when the host notices that no Claude Desktop is connected to the remote server. After a closed lid or a lost network, noticing takes about 5 to 16 minutes with the SSH server's default settings, and the 60 minutes run from that point.

At the limit, the remote server stops and ends its Claude Code engines, so a turn that is still running is lost. The limit, set in `/etc/claude-desktop-ssh/settings.json`, requires Claude Desktop 6.6395.0 or later on each device that connects.